Forking a remote-control session from the Claude app was added in Claude Code 2.1.273. It applies to sessions that were started in either of two ways, with a command-line flag or with a slash command:

```bash
claude --remote-control
```

```
/remote-control
```

When the user forks such a session in the Claude app, the fork runs as a background session on the user's computer.